Support staff at a fishing tackle retailer repair the same stalled chat several times a day. One web lookup setting has gone bad, and their script patches each affected conversation as it fails, while every fresh conversation breaks in the same way.

The script fixes only one of two places. On Claude Managed Agents (beta, header `managed-agents-2026-04-01`), a session rechecks its `web_search` and `web_fetch` configuration when it first initializes the tool. A setting that has become invalid causes a `session.error` event and a return to `idle` with no retry. The full repair has three steps:

1. Update the session's tools with the corrected setting.
2. Update the agent too, so that new sessions start with the corrected configuration.
3. Send a new `user.message` to continue the session.

The retailer's script is missing step 2.